**`memorySyncIntervalMs: null`**

`memorySyncIntervalMs: null` disables memory support entirely on a TypeScript `EnvironmentWorker` in self-hosted Claude Managed Agents (beta); Python uses `memory_sync_interval=None` and Go a negative `MemorySyncInterval` duration. Such a worker neither downloads nor syncs memory stores. A session that has stores attached runs anyway, and its system prompt goes on describing those stores. Reserve this setting for workers whose sessions never attach a memory store.

```typescript
new EnvironmentWorker({ client, environmentId, environmentKey, workdir: "/workspace", memorySyncIntervalMs: null })
```